In late June 2026, the head of IT at a product design studio listed the systems her team relied on: Okta for logins, then Figma, Linear, and Slack. She wanted to know which of them she could grant to everyone in Claude centrally.

At the June 18, 2026 launch of Anthropic's enterprise-managed authorization, which provisions MCP (Model Context Protocol) connectors through an identity provider, Okta was the supported identity provider, and additional ones were described as coming soon. The supported MCP providers were Asana, Atlassian, Canva, Figma, Granola, Linear, and Supabase. Slack was listed as coming soon. At that point she could cover Figma and Linear but had to wait for Slack, which Anthropic's update of August 24, 2026 later listed as supported.